Trigger conditions are statements in a Claude API tool's `description` that say when the tool should be called, for example "Call this when the user asks about current prices or recent events". They matter particularly on recent Claude Opus models, which reach for tools more conservatively. On those models, adding trigger conditions gives a measurable lift in the should-call rate, meaning how often the tool is called when it ought to be.